Amara leads a customer support team whose Astravue setup has grown over time: custom fields on tasks, its own statuses, tags and saved filters. She wonders whether using Claude with it would cover only basic tasks, or would force her team to change how it works.

According to its listing in the Claude marketplace, the Astravue App has tools spanning tasks, subtasks, dependencies, custom fields, statuses, tags, time tracking, saved filters and workspace members. That range includes the pieces Amara's team relies on. The listing presents the app as something that complements the Astravue workspace, working "alongside the workflows your team already uses." For Amara, it means reaching the same workspace from Claude, with her team's fields, statuses, tags and filters among the areas the tools cover.